**My receiver was down overnight. How can I tell whether I missed an alert about one of our customer-managed encryption keys?**

Anthropic won't report the missed event, so test the keys directly. In the organization webhooks beta on the Claude API, encryption key events tell you that your key management service (KMS) keeps refusing a customer-managed key, or that the key works again.

After confirming that your endpoint's `state` is `enabled`, list your keys and validate every one of them. For a key that you received no event about, a `success` result is enough, and you can stop checking there. The exception is when Messages API requests are failing: in that case `success` alone doesn't close the matter.